Event planners upload long guest lists to a banquet seating tool, which streams a table plan from Claude Sonnet 5.6. Small parties work. For large ones the tool reports "connection stalled," because its watchdog discards streamed events that contain no characters and then concludes that nothing is arriving.

On Claude Sonnet 5.6 and Claude Opus 5.6, thinking summaries do not stream while the model thinks. If a `thinking` block gets a summary, it shows up only after that block's thinking is over. In the meantime the client receives `thinking_delta` events whose `thinking` string is empty:

```json
{"type": "content_block_delta", "index": 0, "delta": {"type": "thinking_delta", "thinking": ""}}
```

The watchdog should count each of these as progress and restart its timer when one arrives. The client then stays connected through the thinking phase and does not time out before the seating plan begins.